**Self-hosted Claude Managed Agents: how access is granted**

Self-hosted Claude Managed Agents is opened to customers who ask their Anthropic account team for it. Access is tied to a Claude Console organization. A person who belongs to an organization that already has it signs in to the Claude Console at platform.claude.com and switches to that organization.